**Q: Do our developers still need gcloud or az to sign in when they use Claude Code on Vertex AI or Foundry?**

Not if your organization is managed in Anthropic's Enterprise Admin Console. Claude Code 2.1.345 (December 10, 2026) added two sign-in options to the `/login` command for such organizations: Workforce Identity for Vertex AI, and Microsoft Entra ID for Foundry. This sign-in replaces gcloud or az. A developer on Vertex AI runs `/login` and signs in with Workforce Identity, while one on Foundry uses Microsoft Entra ID. The condition matters: these options were added for organizations managed in the Enterprise Admin Console, so confirm that yours is before you change your setup instructions.